Until now, a math tutoring chatbot has sent each student's question to Claude as a plain string, as in `{"role": "user", "content": "Hello, Claude"}`. Students have started photographing their worksheets, and the developer can't see where a picture fits in a string.

In the Claude Messages API, a user message's `content` can instead be a list of blocks. A block is an object whose `type` says what it holds. An image request uses an image block, `{"type": "image", "source": {...}}`, and a text block for the question. Anthropic's own example puts the image block first and the text block after it, as this Python code for `claude-opus-5-6` does:

```python
import anthropic

content = [
    {
        "type": "image",
        "source": {"type": "url", "url": "https://example.com/worksheet.png"},
    },
    {"type": "text", "text": "What is in the above image?"},
]

message = anthropic.Anthropic().messages.create(
    model="claude-opus-5-6",
    max_tokens=1024,
    messages=[{"role": "user", "content": content}],
)
```

The `source` type can be `base64`, `url`, or `file`.